Where does a candidate stand, how many days have passed since any activity, and whom should the recruiter ask? In the Greenhouse plugin on the Claude marketplace, such questions are answered by searching across Greenhouse applications and returning the req (job requisition), status, stage k of n, what comes next and the next interview, together with which scorecards are in and which were started but not submitted. The skill that does this is candidate-status.